**What do I pass to the batch cancel call, and is it `void`?**

*Adding a "Stop" button to an internal tool that runs Claude Message Batches from Java. I store only the batch's ID. Is that enough?*

The ID is enough. In the Claude Java SDK, the `cancel` method of `client.messages().batches()` takes a batch ID, which is the value `batch.id()` gives you after creating the batch. It is not `void`: the call returns a `MessageBatch` representing the batch being canceled.

```java
MessageBatch canceled = client.messages().batches().cancel(batch.id());
```

Substitute your stored ID for `batch.id()`. The button's handler can read `canceled.processingStatus()` from the returned object, which shows `canceling` right after the call.